On a phone, Claude's chat input and navigation bar can sit on top of an MCP App that occupies the entire display. This is how full screen mode behaves on mobile, and it's why essential controls belong within the safe area, where those overlays don't cover them. Developers designing these interactive interfaces for that mode should span the viewport's full width and handle both landscape and portrait when appropriate.